"We really saw an opportunity to re-architect the whole system and make this a very agent-first experience," said Nikhil Mathew about his company's move away from constrained, task-specific AI. In the rebuilt system, by his account, a multimodal agent uses tools to research, build the brand and design the whole experience. Mathew is Co-founder and CTO of the sales-asset startup Mutiny, and the event that prompted the rebuild was the arrival of Claude Opus 4.